Fare zones, transfer rules and holiday timetables make up the long system prompt of a city transit helper. Riders asking simple questions now wait while Claude reasons. A large or complex system prompt can make Claude think more often than wanted, and one remedy is to say when thinking is worthwhile:

```text
Thinking adds latency and should only be used when it will meaningfully improve
answer quality - typically for problems that require multistep reasoning. When in
doubt, respond directly.
```

Depending on the model, effort can be the better control. If the helper runs on Claude Fable 5.2, the developer lowers the effort level instead of adding this prompt: in Anthropic's testing, an instruction to answer directly without deliberating didn't stop that model from thinking at `medium` effort and above. On Claude Sonnet 5.6, `low` effort comes first, and the prompt Anthropic tested on that model reduces thinking further.